`there is nothing here to open one for` is how Claude Code's `/ship` command says that it has no work to put in a pull request. You have no uncommitted changes, and every commit on the branch is already on the default branch, or merging those commits would change nothing there. Make a change, or check out the branch that holds your work, and then run `/ship` again with the same arguments.